**Q: New to this. Could someone show me a full curl command that creates a group called "Engineering" in our Claude Enterprise org?**

Here is a request to the Claude API's Create RBAC Group endpoint that does it:

```bash
curl https://api.anthropic.com/v1/organizations/rbac_groups \
    -H 'Content-Type: application/json' \
    -H 'anthropic-version: 2026-10-21' \
    -H "Authorization: Bearer $ANTHROPIC_API_KEY" \
    -d '{
          "name": "Engineering"
        }'
```

The key is read from the `ANTHROPIC_API_KEY` environment variable and sent as a bearer token in the `Authorization` header. The JSON body holds only `name`. The `anthropic-version` header is optional on this endpoint. A successful call returns HTTP 200 with an `RBACGroup` object whose `source_type` is `"direct"`. Only Claude Enterprise organizations have access to the RBAC Groups API.